**`result.usage` in a `turn.step` hook (Claude Code mods)**

`result.usage` holds the token counts that the Claude API reports for one request: `input_tokens`, `output_tokens`, `cache_read_input_tokens`, and `cache_creation_input_tokens`. It also includes the `model` that answered. A Claude Code mod reads it in a `turn.step` hook, the JavaScript async generator that runs for each model request, where `result` is the value of `yield* next(e)`. A result may report no token counts, so check first.

```javascript
on('turn.step', async function* ($, e, next) {
  const result = yield* next(e)
  if (result.usage) $.ui.log(result.usage.model + ': ' + result.usage.output_tokens)
  return result
})
```